Server-managed settings and endpoint-managed settings are the two approaches that Claude Code supports for centralized configuration. Server-managed settings, available on Claude for Teams and Claude for Enterprise, are delivered from Anthropic's servers. Endpoint-managed settings are deployed directly to devices by way of MDM (mobile device management) configuration profiles, native OS policies such as macOS managed preferences and the Windows registry, or managed settings files.